# Design Note: One Library per Job in a Claude and MongoDB RAG System

The Claude Cookbook tutorial "How to build a RAG system using Claude and MongoDB" (March 6, 2024) has three parts: setting up the environment and configuring a MongoDB database; handling data, including vector search indexes and preparation for ingestion and queries; and having Claude models generate precise responses from the context that the database returns. That last idea is retrieval-augmented generation, or RAG. The notebook installs five Python libraries, each with a distinct role.

| Job | Library | What it is |
|---|---|---|
| Reach Claude | `anthropic` | Anthropic's official Python library |
| Reach embedding models | `voyageai` | VoyageAI's official Python client library |
| Work with the database | `pymongo` | PyMongo, a Python toolkit for MongoDB |
| Obtain prepared datasets | `datasets` | Part of the Hugging Face ecosystem |
| Shape tabular data | `pandas` | A data science library |

Generation and embedding go through separate clients in this design. The `anthropic` library opens up the Claude family of models, which the tutorial describes as able to understand text and images. Embeddings come from a different provider: `voyageai` gives access to VoyageAI's suite of embedding models.

Interactions with the MongoDB database are enabled by `pymongo`.

The remaining two libraries concern data. Installing `datasets` gives access to a number of pre-processed, ready-to-use datasets of the kind used for training, fine-tuning or benchmarking machine learning models. `pandas` supplies the data structures and methods for manipulating, processing and analyzing data.